**How to have Claude tidy your desktop**

These steps use the Claude Desktop app, which gives Claude a way to reach files on your computer while the app is open.

1. **Install the app and open a task.** Download Claude Desktop and start a new task in it.

2. **Grant access.** When the prompt appears, allow access to your desktop or to a folder.

3. **Describe the job.** A short request is enough:

   > Please help organize my desktop. Evaluate all of the scattered files and organize based on the contents inside of them.

4. **Name what is off limits.** Mention anything Claude shouldn't touch. The folder for a project you are in the middle of is the typical case.

5. **Do other work while it runs.** Sorting a full desktop takes a while, and you don't need to watch it. Start another task from the sidebar for whatever else you have to do. The dot or icon next to the organizing task in the sidebar changes when that task needs your attention.

6. **Check the result before calling the job done.** Claude finishes with a summary of what changed, including a "Cleaned up" list of the things it removed. Read that list and confirm that only real junk was deleted. Then open a file or two in the new folders to see whether they landed where you would look for them.

Scale the last step to what the files are worth to you. Screenshots need only a skim, while a tax form or a contract deserves a closer look.